**Parsed JSON or raw body for webhook verification?**

*My Rust web handler normally deserializes the JSON before my code sees it. For Claude Managed Agents webhooks, can I serialize that value again and pass it to the SDK's verify method?*

Pass the raw request body instead. The beta method `client.beta().webhooks().verify(&body, &headers)` expects `body` to be the delivery's body as it arrived, so set up the handler to give you that body unparsed.

```rust
let event = client.beta().webhooks().verify(&body, &headers)?; // body: the raw request body
```

You don't lose the structured data by skipping your own deserialization. The method checks the signature and timestamp of the delivery and then returns the parsed event, which is the value to use in the rest of the handler.